**Preserved thinking on Claude Platform**

Preserved thinking governs when Claude uses thinking blocks from earlier turns of a conversation. Two conditions must both hold: the current model can read the blocks, and nothing before them has changed, including the system prompt, the tools and the earlier messages. The feature interacts with on-demand compaction in the Messages API, which replaces earlier messages with a summary. On models with preserved thinking, the thinking blocks in turns kept after that compaction can stay valid under stated conditions.